**Managing Zeeg meetings from Claude**

*Question: I'm new to this. Can Claude only create new Zeeg bookings, or can it also deal with all the changes that come afterwards?*

It covers the later changes too. The Zeeg plugin for Claude includes a skill named `booking-operations`, which works on Zeeg meetings through the Zeeg MCP tools. Besides booking a meeting, it can reschedule one, cancel one or hand one over. It also marks no-shows and finds open times. The skill is meant for requests such as scheduling someone, finding a slot, or moving or cancelling a booking. A request to find a free time and shift an existing Zeeg meeting into it would therefore fall to `booking-operations`.